A Zoom RTMS integration that needs to analyze screen shares cannot do so with the free Gemma, Qwen or DeepSeek models on OpenRouter, according to the AI Integration Patterns guide in the Zoom plugin for Claude. A developer in that position is advised either to switch to a paid model or to leave image analysis out. The cause, as the guide's table of free model considerations labels it, is "No image support".